**Building a product picker for an artifact report**

While adding a drop-down to an admin dashboard, Keiko has to decide which Claude tools people can pick when viewing daily artifact counts. She copied the list from a cost report, which includes `office_agent`.

That list is too broad for the Claude API's Get Artifact Activity endpoint, `GET /v1/organizations/analytics/artifacts`. Its `product` values are limited to the surfaces that create artifacts: `chat`, `claude_code`, `cowork` and `chat_cowork_unified`, which stands for Chat and Cowork unified. The last one is accepted as a `product` filter value only where Chat and Cowork unified is available, so Keiko should offer that option only when it applies to her organization. Selecting Claude Code would send this, with a `read:analytics` key:

```bash
curl -G https://api.anthropic.com/v1/organizations/analytics/artifacts \
    -H 'anthropic-version: 2026-10-21' \
    -H "Authorization: Bearer $ANTHROPIC_API_KEY" \
    -d 'date=2026-09-01' \
    -d 'filter[]=product:claude_code'
```